**Telling script-made tool calls apart**

*Quick one. Messages API, async tools plus programmatic tool calling. What in the response reveals that a tool call came from code Claude wrote rather than from Claude?*

Read the `caller` field on the `tool_use` block. If it names code execution, Claude's code made the call through programmatic tool calling.

That check should come before your handler decides how to reply. Async tools normally let you send a `tool_result` with `status: "running"` and follow up later, but that option is closed for a call from Claude's code. Reply with a final result instead, for example:

```json
{ "type": "tool_result", "tool_use_id": "toolu_01", "content": "Lint finished: 3 warnings" }
```

The code waits about 4 minutes for it.